Two inline placeholders keep unsupported material visible in demand letters drafted with Anthropic's claude-for-legal repository. `[VERIFY: specific claim]` marks a fact that cannot yet be traced to a document, date or witness, and `[CITE: statute/section/case]` stands wherever legal authority goes, since citations must not be invented. Authorities that the user provided in the intake are carried into the letter faithfully. Both conventions are drafting rules that the `/demand-draft` skill in the litigation-legal plugin sets for Claude.